**Q: I came across something called Altimate Code while browsing Claude plugins. I'm pretty new to all this. What does it actually do?**

Altimate Code is a plugin in the Claude marketplace, listed at claude.com/marketplace/plugins/altimate-code. Its job is delegation: it hands dbt and data warehouse work over to altimate-code, which the listing describes as a specialized CLI agent, meaning an agent that runs from the command line. Two names are involved, and they refer to different things. Altimate Code is the plugin that you install, and altimate-code, written in lowercase with a hyphen, is the agent that receives the dbt and warehouse tasks. The listing's own description begins, "Delegates dbt and warehouse work to altimate-code, a specialized CLI agent".